Brand protection and Enforcement posture are separate sections in the profile of the ip-legal plugin, part of Anthropic's claude-for-legal repository. According to the map in the `/ip-legal:customize` skill, Brand protection holds the enforcement posture on marketplace takedowns, domain squatters, and parody / fair use calls. Enforcement posture holds the rules for when to send a cease-and-desist letter (C&D) versus a cure letter versus a suit, plus escalation triggers by infringement type.